**So the first two parts of the prospect-intake "What to Expect" note just recap the prospect's files and say a proposal is coming?**

That's correct. In the "What to Expect" template of the prospect-intake skill, part of Anthropic's Claude for Financial Advisors plugin, the opening section, "What We Received," lists the files and accounts that were reviewed. The template asks for plain English and offers the example "your 401(k) statement and brokerage account export."

"What Happens Next," the second section, is a single fixed sentence addressed to the prospect: "We are now preparing your full proposal from the information you provided." Together the two sections tell the prospect which of their materials were reviewed and that the full proposal is being built from what they supplied.